**I'm new to remote sessions in Claude Desktop. I typed my one-time code and got connected over SSH, but a notice says the host "refused the second sign-in" and attachments are off. What second sign-in?**

It's the sign-in for file transfer. The notice means the host turned that sign-in down, which leaves the SFTP-based features off: previews, attachments, the Changes pane, and your computer's plugins. One way this happens is entering the same one-time code twice.

If you see the message on every connection, move to a sign-in method that doesn't prompt you at all, such as a key held by the SSH agent. Then quit and reopen Claude Desktop and start a new session so the features return.